The developer of a community-forum moderation helper gives Claude a tool that posts notices. He wonders what to do when Claude starts writing a notice and then declines the request partway, leaving a half-written call in the reply.

The Claude API marks such a turn with `stop_reason` set to `"refusal"`. A refusal can cut a `tool_use` block, the part of the message holding a tool call, off in the middle of its input. The tools from that turn must never run. With the streaming beta tool runner in the TypeScript SDK, created by `client.beta.messages.toolRunner` with `stream: true`, the check follows `finalMessage()`:

```typescript
for await (const messageStream of runner) {
  const message = await messageStream.finalMessage();
  if (message.stop_reason === "refusal") break;
}
```

Breaking leaves the loop before the runner executes that turn's calls. The check matters especially on `@anthropic-ai/sdk` releases before 0.121.0, which run the turn's tools anyway.